**Update Environment (Claude API, beta)**

Update Environment is a beta method of the Claude API that changes the configuration of an environment that already exists. It is called with `POST /v1/environments/{environment_id}`. The only path parameter is `environment_id`, a string that identifies the environment to modify, such as `env_011CZkZ9X2dpNyB7HsEFoRfW`. An environment here is a resource that is either cloud or self-hosted, and the same method serves both kinds.

```
POST /v1/environments/{environment_id}
```